**Q: I'm new to Zoom development and the SDK names blur together. Which skill in the Zoom plugin covers putting meetings or video into an app?**

It depends on what you are building. The "Choose Your Path" table in `zoom-general`, the cross-product reference skill of the partner-built Zoom plugin in Anthropic's knowledge-work-plugins repository, separates five cases:

- Embedding Zoom meetings in your app goes to `zoom-meeting-sdk`.
- A custom web UI around a real Zoom meeting goes to `zoom-meeting-sdk-web-component-view`.
- Custom video experiences on Web, React Native, Flutter, Android, iOS, macOS, Unity or Linux go to `zoom-video-sdk`.
- Pre-built UI components for Video SDK go to `zoom-ui-toolkit`.
- An app that runs inside the Zoom client goes to `zoom-apps-sdk`.

The skill adds that `zoom-video-sdk` is only for a custom session product rather than a Zoom meeting.